**The `Couldn't verify` message before Claude Code v2.1.296**

`Couldn't verify your organization's policy for cloud sessions` covered more cases before Claude Code v2.1.296. On those versions, an organization policy request that had failed, whether from no route to the API, a proxy refusal, a server error, or rejected credentials, printed this message as well. From v2.1.296, such failures on shell commands using `--cloud` or `--teleport` print a `Cloud sessions aren't available:` message naming the cause.